A new hire supporting a recruiting-pipeline agent copies a documented command to inspect the database migration job, but the cluster has nothing called `cma-server-migrate`. The deployment was first installed on release 0.15.0 or earlier.

The explanation is `earlierNames: true` in the server values file of self-hosted Claude Managed Agents on Kubernetes. With that setting, objects keep their earlier names through every upgrade, so commands have to use those names in place of the documented ones:

| Object | Documented name | Name to use |
| --- | --- | --- |
| Server's Deployment and Service | `cma-server` | `cma-onprem` |
| Migration Job | `cma-server-migrate` | `cma-onprem-migrate` |
| Each environment's Job | `cma-server-environment-<name>` | `cma-onprem-environment-<name>` |

The new hire reruns the command with `cma-onprem-migrate`. A namespace argument of `cma-server` is left alone, because the setting doesn't affect the `cma-server` namespace.